Whether a given action works from a Claude chat on an Android device depends on the plan in only two cases. Reading data from Health Connect (the Android platform that centralizes health and fitness data) needs a Pro, Max or Ultra plan and is in beta. Location access is currently closed to Team and Enterprise members. Apart from those, Claude's Android app integration is available on every plan, and it reaches native and third-party apps alike, covering messaging, email, calendar, alarms, timers, maps and location services.